**In code review, a teammate imported a class from deep inside `anthropic` that appears nowhere in the docs. He argues it has no leading underscore, so it's fair game. Who's right?**

Your caution is justified. Being importable doesn't give that class a stability promise. The Anthropic Python SDK generally follows SemVer (semantic versioning), but it makes an explicit exception for library internals that are technically public yet not intended or documented for external use. Those may change in backward-incompatible ways in a minor version. If the class falls in that category, your code could break on a minor upgrade of `anthropic`, with no major version bump to warn you. The safer review comment is to ask for a documented equivalent; the Python API Reference covers every API method and parameter.